**If my Claude Code workflow script hands `pipeline()` a list of 5,000 files, will it just process what it can and skip the rest?**

It won't skip anything quietly; the call errors. In a dynamic workflow, `pipeline()` runs one subagent per list item and `parallel()` runs a set of agent tasks at the same time. Either one accepts at most 4,096 items in a single call, and the runtime rejects a longer list with an error. A silent cap would drop part of the workload without the script ever knowing.

A second limit also applies: a run allows 1,000 calls to `agent()`, the function that spawns one subagent. That cap guards against runaway loops, so one agent per file across 5,000 files exceeds it too.